**Why the orchestrator's stale-poll threshold isn't 60 seconds**

*I copied my runner's 60-second stale-poll alert over to the Claude Code orchestrator. Same metric name, so same number, no?*

No, the sample rule uses 90. In Claude Code self-hosted environments (public beta on Team and Enterprise plans), the orchestrator starts runners as sessions queue, and its poll loop waits on hook execution, so the runner's flat 60 seconds is too tight:

```yaml
- alert: ClaudeOrchestratorPollStale
  expr: claude_code_self_hosted_orchestrator_last_poll_age_seconds > 90
  for: 2m
  labels: {severity: warning}
```

The 90 is roughly `--hook-timeout` plus a margin at default settings. The two metrics also differ: the orchestrator's measures time since the last poll attempt, successful or not, while the runner's measures time since the last success. Pair it with `claude_code_self_hosted_orchestrator_connected` to catch failing polls.